The Claude Console setting for letting API keys perform sensitive actions grants more than its description suggests: with it on, API keys can also manage admins. For that reason an admin should check it. Anthropic enabled the setting on January 7, 2027 for most organizations whose keys had recently performed sensitive actions such as inviting members, so that their existing scripts would keep running after API keys lost that ability by default.